A choir-rehearsal planner is moving from the Claude API to Claude Models on Google Cloud (Google managed). Directors keep a season-long chat, and today the API condenses past concerts while Claude's recent reasoning is kept. The developer worries that the move will shrink her model choices.

For this feature it does not. Compaction and preserved thinking (beta, Messages API) lets the API summarize older messages while thinking blocks in kept turns can stay valid. Claude Models on Google Cloud (Google managed) supports it on exactly the Claude API's models:

- Claude Haiku 5.5
- Claude Sonnet 5.5 and Claude Sonnet 5.6
- Claude Opus 5.5 and Claude Opus 5.6
- Claude Mythos 5.1 and Claude Mythos 5.2
- Claude Fable 5.1 and Claude Fable 5.2

Whichever of the nine she uses now is listed on both platforms, and `compact-2026-09-04` remains the required beta header.